Before picking a cloud route for a screenplay-budgeting tool, a developer fills in a comparison table. One row reads "option where Anthropic keeps no prompts or responses, even with Claude's most capable models," and every cell is blank.

Enterprise Frontier Safeguards (EFS) fills that row. It launched in beta on November 23, 2026, as Zero Data Retention (ZDR) for eligible organizations that use Claude's most capable models. The launch named three platforms: Claude Platform, Claude Platform on AWS, and Claude Models on Google Cloud (Anthropic managed). Encrypted copies of prompts and responses, called Sealed Safety Data, go to a bucket in the customer's own cloud account.

Each cell needs conditions beside it. The organization must be eligible and get access through the EFS setup guide. A workspace on Anthropic-managed storage isn't on EFS, because Anthropic stores its Sealed Safety Data.